**Interview problem: customizing a summary for a debugging agent**

*Problem.* A debugging agent on the Claude API runs on a model with preserved thinking (replayed `thinking` blocks are verified against the conversation before them), such as Claude Fable 5.1. The team wants summaries that record ruled-out hypotheses, many of which appear only in the thinking. They propose on-demand compaction (beta `compact-2026-09-04`) with `instructions` reading "List every hypothesis and its status." They also plan to add `output_config.format` for a fixed schema and `stop_sequences` to bound the text. Assess the plan.

*What a strong answer covers.*

1. **The feature fits.** The on-demand summarizer reads the entire conversation, earlier thinking included, with or without custom text. Threshold compaction would be the weaker option: given custom instructions on a model with preserved thinking, it omits earlier thinking.

2. **The instruction text is incomplete.** Custom `instructions` are a full replacement for the server's summarization prompt, so nothing from the default remains. The conversation's `tools` are still on the request, and the team's wording must ask for text only and no tool call. A call that ends with `stop_reason` `tool_use` yields no block. An improved version reads: "List every hypothesis and its status. Reply with text only and do not call any tool."

3. **A blank template is silent.** If the team's template renders to a blank value, it counts as absent and the server's prompt is used.

4. **Both extra fields must go.** A compaction request is rejected when it carries `output_config.format` or `stop_sequences`. The third setting with the same effect is a `tool_choice` of type `any` or `tool`, so the candidate should check that the agent's normal requests do not pass one along.